Release nights have a rhythm for Dmitri: every few minutes he returns to his terminal and asks Claude Code again whether the deployment has finished. He sets a phone timer to remind himself.

The `/loop` command replaces the timer. Added in Claude Code 2.1.71 on March 7, 2026, it runs a prompt or slash command on a recurring interval:

```
/loop 5m check the deploy
```

That release also added cron scheduling tools for recurring prompts within a session. A way to halt them followed three days later: Claude Code 2.1.72 (March 10, 2026) added the `CLAUDE_CODE_DISABLE_CRON` environment variable, which immediately stops scheduled cron jobs mid-session. Dmitri can start the loop when the deploy begins and turn to that variable if scheduled jobs need to stop at once.